**Deciding whether to clear old thinking in our Claude Opus 5.6 assistant. What do I gain and lose by leaving it in?**

Claude Opus 5.6 keeps thinking from all earlier turns by default. Leaving those blocks in allows prompt cache hits across the conversation, and it has no negative effect on model performance, so answer quality isn't a reason to clear them.

The price is space: kept blocks use more of the context window, each at the length of the full thinking, and they're billed as input. If conversations are running out of window, thinking block clearing changes the default. Clearing a block makes cached messages miss from that block on, so you are trading cache hits for room in the window.